# Comparing the Five `check` Kinds in clinical-note-extract

The clinical-note-extract skill, part of the healthcare plugin in Anthropic's anthropics/healthcare repository, pulls structured values out of clinical notes. A schema field may carry a `check`, which names a validation that runs in step 3, after a worker subagent has extracted the field's `value`. The skill currently defines five kinds.

| kind | parameters | effect in step 3 |
|---|---|---|
| `terminology` | `via` | looks `value` up against a connector and attaches `{code, code_status, display}` |
| `range` | `min`, `max`, optional `unit` | flags a value outside `[min, max]` and any unit mismatch |
| `date` | none | confirms the value parses as a date at the precision the note gave |
| `pattern` | `regex` | flags a value that doesn't match |
| `enum` | `values` | flags a value that is not in the list |

The `terminology` kind differs from the other four in that it adds coded data to the result. Its `via` parameter holds whatever identifier the user's connector answers to, which is `icd10cm` in the skill's own example.

Three kinds raise flags. For `range`, the unit matters because the worker records a number's unit exactly as the note wrote it, so the expected unit belongs in `check.unit` when mismatches should be flagged. Both `pattern` and `enum` test the value against something the schema supplies, a regular expression in one case and a list in the other.

Only `date` needs no parameters. It pairs with the skill's rule that dates keep the note's precision: "June 2020" stays `"2020-06"`, and a day is never invented.

The list is open-ended. A new kind requires one new branch in the validation pass, while `rules.md` (the rules that workers follow) and the worker's contract stay as they are.